**Comparing the three marks in a privilege log review: ✅, ⚠️ and ❌**

In Anthropic's claude-for-legal GitHub repository, the litigation-legal plugin includes a skill named privilege-log-review (`/privilege-log-review`). It has Claude mark each entry of a privilege log, the list of documents for which privilege is claimed. Each mark comes with a stated limit.

| Mark | What it signals | The limit that the skill sets |
|---|---|---|
| ✅ | The entry is confidently privileged, and the designation stays without a flag. | Correctness is not guaranteed. |
| ✅ + ⚠️ | The call is uncertain, so the designation stays and the entry is flagged. | Claude is told not to make the close call. |
| ❌ | The entry is assessed as confidently not privileged. | It is a recommendation only, and the log is not changed. |

Of the three, ⚠️ hands a question over most directly. The skill defines it with the words "a human decides," and it instructs Claude to leave close privilege calls unmade.

A ❌ can look like a deletion, but it is not one. Claude is told never to strip a privilege designation from the log on the strength of its own assessment. The mark is recorded for the attorney as a recommendation, and the designation remains on the log until the attorney removes it.

An unflagged ✅ is not a warranty either. The skill states that it does not guarantee that its privileged calls are correct, describes its work as a first pass, and places responsibility for the log on the attorney.